**Stopping automatic downscaling of large images sent to Claude**

Text in a very large screenshot can become harder to read once the image is scaled down, and Claude vision models, Claude Sonnet 5.6 among them, might resize any picture that is too big. One remedy is to handle size in the application by resizing first, cropping, or combining the two. An application that would prefer a failure to a resize, which matters when it asks for pixel coordinates, can request that behavior per image. The control is the `transformations` field on the Claude API `image` block, marked with:

```json
"oversized_image": "error"
```